# Code review: shell aliases for Claude Code agent view

A pull request adds aliases for opening agent view, the research-preview screen that dispatches and tracks background Claude Code sessions.

```bash
alias agents-plan='claude agents --permission-mode plan --model opus --effort high'
alias agents-flex='claude agents --dangerously-skip-permissions'
alias agents-locked='claude agents --restricted'
```

**`agents-plan`: approved.** Flags given when the view opens become defaults for every session dispatched from it. `--permission-mode`, `--model`, `--effort`, and `--agent` all work this way, and `--effort` accepts whatever the top-level flag accepts, `ultracode` included.

**`agents-flex`: change requested.** The description says this alias should let people switch into bypass mode when needed. The flag used does more than that. `--dangerously-skip-permissions` is shorthand for `--permission-mode bypassPermissions`, so sessions launched from the view start in that mode, where a session nobody is watching acts without approval. For that reason a background session started this way needs the user's acceptance of the bypass disclaimer on record, and either spelling of the flag shows the disclaimer to someone who hasn't accepted it before.

The stated intent matches a different flag:

```bash
alias agents-flex='claude agents --allow-dangerously-skip-permissions'
```

This version shows the same disclaimer. Accepting it adds `bypassPermissions` to the `Shift+Tab` cycle of each dispatched session, and the sessions don't start in that mode.

**`agents-locked`: approved with a comment.** It starts every dispatched session in restricted mode, as though each had been given the top-level `--restricted` flag. Please note beside the alias that it needs Claude Code v2.1.248 or later.